# How Claude Code's ultrareview posts findings to a GitHub pull request

Ultrareview, a research preview feature of Claude Code started with `/code-review ultra`, sends a fleet of reviewer agents into a cloud sandbox to find and verify bugs. Its findings normally appear in the session. From Claude Code v2.1.227 onward, a review of a pull request on `github.com` can also deliver them to the PR itself.

**What appears.** The findings arrive as one plain comment written from your own GitHub account and closed by a "Generated by Claude Code" note. The comment is neither a review nor an approval. A review of a branch has no such option, and its findings are shown in the session only.

**Who decides.** You do, on every run. The default is `--no-post`, and a choice to post on one run does not carry over to the next.

**How it travels.** Your machine does not send the comment. Claude Code passes the review's session ID to the Anthropic API, and the API publishes the findings stored for that review through the GitHub account you connected to Claude. Posting needs the same claude.ai sign-in that the review needs. It is unavailable on third-party providers, and also when the environment variable `CLAUDE_CODE_DISABLE_NONESSENTIAL_TRAFFIC` is set.

**What Claude reports.** One of three results follows:

| Outcome | What Claude does |
| - | - |
| Posted | Gives you a link to the new comment |
| Already posted | Links to the pull request and does not post again, because an earlier post of the same review put the comment there |
| Failed | Explains the reason and leaves the findings in your terminal for you to post by hand |